Responsibility for what a marketplace listing says about a product rests with the provider, and Anthropic gives no warranty that such content is accurate, complete, or error-free. Anyone who purchases, deploys, accesses, or uses the product agrees to comply with the provider's terms of service and the terms of any applicable bundled open source software licenses. These conditions appear on the Claude Marketplace listing for Harvey, the Claude-powered legal AI platform.